For a Claude Enterprise report to count a claude.ai project's usage under a code like `CC-4410`, that code has to be set on the project. Setting it depends on earlier steps, done in this order: look up the category (the tag key), put the code on the key's list when the key requires that, and locate the project's ID. Setting the tag comes last. This sequence is the Admin API workflow for project tags, a beta feature.